The head of legal operations at a manufacturing company wants her team's community skills chosen to fit their work, and she wants a written policy on which sources are trusted. The full setup of the `legal-builder-hub` cold-start interview (anthropics/claude-for-legal) takes about 15 minutes, against roughly 2 for the quick option, and adds four things.

She gets a calibrated starter pack, meaning a recommended set of community skills matched to her practice. She gets a trusted-sources policy written to `allowlist.yaml`, with registries, publishers and licenses seeded from her deployment context. She also sets update notification preferences, and she supplies an industry and team-size signal that feeds the recommendations. She can choose full when the preamble asks, or run it later:

```
/legal-builder-hub:cold-start-interview --full
```